A team that wants Claude Code to warn about an extra risky call whenever Claude edits a file can add its own pattern in `security-patterns.yaml`, the file that extends the per-edit check of the security-guidance plugin. The plugin's end-of-turn and commit or push layers also accept custom rules. Subtracting is more limited: a single built-in check cannot be taken out, so the available control is switching off an entire layer, which leaves the other layers unaffected.